Seven people were invited to a biotech company's board meeting, one director missed it, and the usual chair handed over to a colleague. An assistant secretary needs the record to show who was really there.

Step 2 of the board-minutes skill in Anthropic's corporate-legal plugin handles attendance. Claude is told to ask for the attendee list, or to offer to pull it from the calendar invite if the calendar connector is authorized. For directors, the starting point is the board composition in `~/.claude/plugins/config/claude-for-legal/corporate-legal/CLAUDE.md`, the practice-level file.

That list is only where the check begins. The skill has Claude ask who was actually present, who was absent, and whether any absent directors had advance notice. It also asks who chaired the meeting and who acted as secretary.